**Worked example: reviewing two workflow changes in anthropics/claude-agent-sdk-typescript**

Suppose a reviewer applies the CLAUDE.md of anthropics/claude-agent-sdk-typescript to two hypothetical edits of GitHub Actions jobs that run the Claude Code action.

**Change A.** The step keeps `--permission-mode auto` in its `claude_args`, but the edit selects a model older than `claude-opus-4-6`, allows extra tools the job does not need, and deletes the step's `--disallowedTools` list.

The reviewer raises three points. First, CLAUDE.md calls for `claude-opus-4-6` or a newer model, since Claude Code reverts to its default permission mode on an older one. That matters because auto mode is the mode in which a tool call that needs permission, and that falls outside the allowed tools, goes ahead only after passing Claude Code's safety review. Second, a job should be allowed only the tools it needs, so the extra tools come out. Third, a step's existing `--disallowedTools` list is kept, so it goes back in.

**Change B.** A job cannot run in auto permission mode. Its author adds it to `EXEMPT_FROM_AUTO_MODE`, an exemption table, gives no reason, and sets a different permission mode on the step.

The approach is the permitted one: a job that cannot meet the auto permission mode protection, or the egress-firewall runner protection, goes into the matching exemption table in `.github/scripts/check_workflow_hardening.py`. Two corrections are still needed. The entry has to include the reason, and the permission mode has to be removed, because a job in `EXEMPT_FROM_AUTO_MODE` must set none at all. Had the author skipped or weakened the check to get the job through, the reviewer would reject that, as CLAUDE.md forbids both.